**Questions developers ask about choosing train cases for an eval hill-climb**

These answers concern hill-climbing a Claude-powered app: rounds of changes scored on a fixed eval, where an analyzer reads transcripts from a train slice and a test slice stays unread.

*The analyzer learns from failures. Why not give it the lowest-scoring cases?*
A slice chosen that way shows it nothing except pathological cases, and it tunes the app for the tail. Those same cases drift back toward the mean on a re-run regardless of any change. The telltale result is a good gain on train alongside a flat test score.

*What is the recommended selection method?*
A random draw, stratified by the first tag of each case (`tags[0]`). Scores from the baseline run of the unmodified app are not a selection criterion.

*What if a random draw leaves too few failures?*
Make train bigger. The target is a handful to a couple dozen failures, and the analyzer may spend its attention on those.

*How is a bad draw detected?*
After the baseline, train and test means should agree within noise. If they do not, draw again before round 1.

*Can cases move between slices later?*
No. Fix the split once and record its IDs in `_state.json`, matching the `prompt_id` values in `baseline/results.jsonl` exactly.

*Does every eval get a split?*
Small sets do not, and neither do cross-case metrics such as ranking or pairwise ordering. Those are scored whole every round, with repeated runs per prompt to tighten the noise.